**Q: We inherited a bag-of-words classifier for screening posts, and it keeps misreading what people mean. Is tuning it the answer, or is this a limit of the approach?**

It's a known weakness of the approach. Traditional ML techniques such as bag-of-words models and simple pattern matching often have difficulty capturing the tone, intent and context of content. Handing everything to people fixes the comprehension problem, because human moderators excel at understanding semantic meaning, but content then needs time to be reviewed. Claude suits moderation that requires both qualities: it combines semantic understanding with the ability to deliver moderation decisions quickly. Needing both is a key indicator for using Claude.